**Could someone get around Claude Tag read-only mode by changing the model from Slack?**

*I've seen locks that cover only the admin website, so I'm suspicious.*

Slack enforces it as well as claude.ai. Claude Tag read-only mode is an organization setting, and while it is on, both places refuse a person's attempt to turn Claude on or off or to change other setting values, such as instructions and the model. There are exceptions, which the Claude Tag read-only mode rules list, so review them before treating any setting as fully locked. The mode restricts people only; scripts and Terraform that call the Claude Tag API, a beta for Claude Enterprise organizations only, are unaffected.